**Mapping an unexpected response value to my own class (Anthropic Java SDK)**

*Suppose a Claude API response property comes back in a shape other than its documented type. Can I load it into a class that I wrote?*

You can try to deserialize it from the raw field. First call the property's `_`-prefixed method to get a `JsonField`, which holds the raw JSON value. Then call `asUnknown()` and map the result through `convert()`, passing your class:

```java
import com.anthropic.core.JsonField;
import java.util.Optional;

JsonField<String> id = client.messages().create(params)._id();

Optional<MyClass> myObject = id.asUnknown().map(value -> value.convert(MyClass.class));
```

`MyClass` stands for your custom type, `client` is an `AnthropicClient`, and `params` is a `MessageCreateParams`. The `id` property is only an illustration here. The pattern is intended for a value that isn't the documented type.